**From 120,000 tokens to about 14,000**

One Claude Code command used to take 120,000 tokens of context when run in VS Code or the desktop app. On January 5, 2027, version 2.1.359 brought that figure down to roughly 14,000 tokens, leaving more of the context free for the rest of the conversation. The command in question is `/update-config`.